A family-history agent digs through archives in bursts. Most turns add a few items to the conversation, but some add thirty record searches and results at once. After those bursts, the earlier conversation gets processed again instead of reused, even though none of it changed.

The agent uses prompt caching on the Claude Messages API with a single breakpoint, a `cache_control` marker that it moves to the newest block each turn. Cache writes occur only at the marked block. When a growing conversation pushes the breakpoint 20 or more blocks past the last cache write, that prior entry falls outside the lookback window, which is how far back from the breakpoint an earlier entry can be found.

One breakpoint suits most prompts, but this case calls for several. The developer should place `"cache_control": {"type": "ephemeral"}` on more than one content block, within the limit of 4 breakpoints per prompt.